A combination, in a measured latency search for a Claude API workload, comes in one of three forms. The first has every change off. The second switches on all kept changes that are not trades, a trade being a kept change that costs quality or money. The third takes that set and adds one item at a time: each trade, and each "can't tell" change (one within the noise) still in play. All of them run on every model, effort and thinking configuration carried forward, with the results collected in one table.